**`AsyncAnthropic()` with empty parentheses**

`AsyncAnthropic()` takes no credential when it is created in the Python entrypoint of a per-session sandbox for self-hosted Claude Managed Agents (beta). The worker built on it authenticates with the work item's secret, which the launcher placed in `ANTHROPIC_WORK_SECRET`.

```python
from anthropic import AsyncAnthropic
from anthropic.lib.environments import EnvironmentWorker


async def main() -> None:
    async with AsyncAnthropic() as client:
        worker = EnvironmentWorker(client, workdir="/workspace")
        await worker.handle_item()
```

`handle_item()` is likewise called with no arguments and reads the forwarded `ANTHROPIC_*` variables.